Building a full Search campaign, tracking conversions (including call and offline conversions), looking at cookie consent loss and running location campaigns are among the jobs claimed by one Claude marketplace listing. The same listing also names account audits, wasted spend, search terms and negatives, budget pacing, ad copy and weekly checks for agencies. All of these topics belong to the description of PaidSync.ai's plugin, Google Ads and Meta Ads Skills.